**The pause cut a word in two: I got "An ind". Who glues "ex" back on, me or the API?**

The Claude API does it. With Resumable Messages (beta), a `text` block cut at `max_tokens` shows up in `incomplete_content` for information only:

```json
{ "type": "incomplete_text", "text": "An ind", "citations": null }
```

You send the token from `stop_details.resumption` and leave that item out of `messages`. Once the block completes, it arrives in `content` whole, with its output from every request, including the opening "An ind". This holds even if the block needed several resuming requests to finish.

Your client never joins two parts of a block. Prepending the saved fragment to the finished block would duplicate that text.